"The world's most-referenced cryptocurrency data platform" is how one listing in the Claude marketplace describes the platform that powers its plugin. The platform so described is CoinMarketCap, and the claim appears on the page for the plugin of the same name. That page presents CoinMarketCap MCP, a set of tools for cryptocurrency market analysis that can be added to Claude, and states that CoinMarketCap powers it.